**Q: I'm on my company's Claude plan and set a Google Drive tool to Always allow, but Claude still asked before making a change. Is something broken?**

That can happen on Team and Enterprise plans, and it isn't a fault. On those two plans, Claude can still ask before it makes a change through the Google Drive connector, even when the tool's permission is **Always allow** or the conversation's **Permission mode** is **Auto**. In addition, an Owner or Primary Owner of the organization can limit which approval choices members have, so you may not have every option for the connector. When the prompt appears, read the request and select **Allow once** if you want that change to go ahead. Claude will ask again the next time.